**One error fixed, another one triggered**

A developer moves an executor to Claude Fable 5.2 and, as the beta advisor tool requires, points the advisor at `claude-mythos-5-2` (`claude-fable-5-2` would also be valid). Brand-new conversations accept the change. An ongoing one that returns its earlier thinking blocks gets a 400 error, since the request fails the prefix check that guards against edits to `system`, `tools` and past messages. Setting `prefix_mismatch_behavior` to `"drop_block"` avoids the error by discarding those blocks. The cause is the advisor tool definition's `model`: altering it edits `tools`, so the switch belongs in new conversations.